**Tracing a day's spend down to model, tier and token type**

Suppose cost jumped one day in early September and the team wants to know which workspace, model, service tier, context window or inference geo drove it, and which cost type or token type grew. Daily buckets combined with all seven dimensions answer that. In Python, the method is `client.beta.organization.analytics.cost.list`, part of the beta Usage and Cost Analytics API. Claude Enterprise organizations see `workspace_id` as `null`, and combinations without any cost produce no row.

```python
import anthropic

client = anthropic.Anthropic()

rows = client.beta.organization.analytics.cost.list(
    starting_at="2026-09-01T00:00:00Z",
    ending_at="2026-09-08T00:00:00Z",
    time_bucket_width="1d",
    group_by=["workspace_id", "model", "service_tier", "context_window",
              "inference_geo", "cost_type", "token_type"],
    limit=1000,
)

for row in rows:
    group = row.group
    print(
        f"{row.starting_at} {group.workspace_id} {group.model} {group.service_tier} "
        f"{group.context_window} {group.inference_geo} {group.cost_type} {group.token_type}: "
        f"{row.cost.amount}"
    )
```